The connector checklist for Claude Enterprise MCP tunnels finds where a connector's request stops when adding the connector fails or no tools appear. It has five points, taken in order:

1. The tunnel stack is connected.
2. The connector's organization lists the tunnel under **Tunnels**.
3. The tunnel has a certificate.
4. The subdomain in the connector URL matches a route in each install.
5. The connector URL includes the MCP server's path, such as `/mcp`.

Each point is a place on the request's path.